**Q: My Zoom Contact Center integration on Android is acting up. Does the Zoom plugin's Android skill come with anything beyond its main file that I can dig through?**

It does. The `contact-center/android` skill, part of the partner-built Zoom plugin in anthropics/knowledge-work-plugins, links to five supporting files for the Zoom Contact Center SDK for Android:

- concepts/sdk-lifecycle.md covers the SDK lifecycle.
- examples/service-patterns.md covers service patterns.
- references/android-reference-map.md is an Android reference map.
- troubleshooting/common-issues.md covers common issues.
- RUNBOOK.md is a 5-minute preflight and debugging checklist.

The first four appear as the skill's quick links, and RUNBOOK.md is listed under operations. For a misbehaving integration, the runbook and the common issues file are the two aimed at debugging and troubleshooting.